**Audience and lesson style of AI Fluency for Scientists (beta)**

The Claude Academy course AI Fluency for Scientists (beta) is written for working scientists in the life sciences. Bench scientists, computational scientists and clinical scientists are all part of its intended audience, and none of them needs prior experience with AI. Lessons are short, running from 2 to 7 minutes each, and the majority are hands-on exercises carried out in Claude.